**Decision Guide: Which CMS Coverage Tool Answers the Question?**

Claude's CMS Coverage connector exposes the Medicare Coverage Database, for Medicare Part B only, through four groups of tools. Matching a question to its group shows what the connector can return.

**Is the question about the whole country?** The national coverage tools apply.

| Need | Tool |
|---|---|
| Official nationwide policies, called National Coverage Determinations (NCDs) | `search_ncds` |
| Coverage analyses and letters | `search_nca_cals` |
| Advisory committee discussions | `search_medcac_meetings` |
| Clinical evidence reviews | `search_technology_assessments` |

**Is it about a region, or about billing?** The local coverage tools apply. Local Coverage Determinations (LCDs) are regional policies from Medicare Administrative Contractors (MACs).

| Need | Tool |
|---|---|
| Regional policies by MAC | `search_lcds` |
| Pending policy changes | `search_proposed_lcds` |
| Billing and coding guidance with CPT/HCPCS codes and ICD-10 requirements | `search_articles` |

**Is the full text of a policy needed?** Detail retrieval tools such as `get_ncd`, `get_nca` and `get_cal` fetch the complete document, with its coverage criteria, indications, limitations, effective dates and documentation requirements.

**Is it a supporting lookup?** The helper tools include these:

| Need | Tool |
|---|---|
| Which MAC serves a region | `get_contractors` |
| Recent national policy changes | `whats_new_national` |
| Recent local policy changes | `whats_new_local` |
| Self-administered drug exclusions | `sad_exclusion_list` |

Two tools are easy to confuse. A local change that is still pending belongs to `search_proposed_lcds`, while recent local policy changes are monitored with `whats_new_local`.